"Step failed. Should we open a ticket with Anthropic, or try the later steps ourselves?" The message comes from a ski resort's IT technician, who is setting up a Google Cloud Storage bucket for a lift-pass support assistant built on Claude Platform.

The developer's answer is neither. When a customer holds the Google Cloud Storage bucket for Enterprise Frontier Safeguards (EFS), the customer's share of the Cloud Storage setup steps is limited to the Google Cloud steps. The resort runs them with the Terraform file and the two `terraform` commands that the vendor took from the Claude Console, which carry the resort's user profile ID. All other steps belong to the vendor, and failures go to the vendor as well.

The developer asks for the details of the failure and tells the technician to leave the remaining steps alone. Stating this split at handoff avoids the question.